When a Claude organization on a Team or Enterprise plan wants access to US healthcare provider records by National Provider Identifier (NPI), the setup falls to an organization owner. The owner opens Admin settings > Connectors and clicks "Browse connectors". From there the owner clicks "NPI Registry" and finishes with "Add to your team", which adds the NPI Registry connector.